Up to 20 seconds is how long the road trip planner quickstart's reset waits for an interrupted, still-running session to go idle before archiving it. Starting over takes two commands. The first archives sessions, the two agents, the vault and its credentials, and the environment on Claude Managed Agents, and deletes `claude-lock.json` last. The second, `./agents/setup.sh`, builds a fresh copy. The archiving step is `./agents/teardown.sh`.

```bash
./agents/teardown.sh   # archive sessions, both agents, the vault with its credentials, the environment, then remove claude-lock.json
./agents/setup.sh      # provision a fresh copy
```